Since asking for a dynamic workflow costs a paid turn, it helps to know beforehand whether the agent is likely to still have it. In a Claude Managed Agents (beta) session, the agent can reproduce only what remains in its context, and compaction of that context may remove the workflow. The sign to look for in the primary thread's history is `agent.thread_context_compacted`. Once that event has appeared, a request to print the workflow may fail, and rerunning the job will not bring the original back.